# Annotated code: a three-way classifier that checks its own result

This Python SDK function sorts a product review into one of three lettered options with the Claude Messages API. It sends no prefill (a closing `assistant` message), which `claude-opus-5-6` would reject with a 400 error.

```python
import anthropic

def classify(review, max_tokens=1024):
    message = anthropic.Anthropic().messages.create(
        model="claude-opus-5-6",
        max_tokens=max_tokens,
        system="Work out the answer in your thinking. Reply in plain text with only the letter of the correct option.",
        messages=[
            {
                "role": "user",
                "content": f"{review}\n\nIs this review (A) positive, (B) negative, (C) mixed?",
            }
        ],
    )
    answer = next(
        (block.text.strip() for block in message.content if block.type == "text"), None
    )
    if answer in ("A", "B", "C"):
        return answer
    raise ValueError(f"stop_reason={message.stop_reason}, answer={answer}")
```

**`system`.** Reasoning is directed into thinking so that the visible reply holds just the letter. No `thinking` parameter appears because `claude-opus-5-6` has thinking on by default. On a Claude 4.6 or later model where it's off by default, the request would add `thinking: {"type": "adaptive"}`.

**`max_tokens`.** A value of `1` would be too small, since thinking tokens count against the limit. The Java and PHP SDKs call the setting `maxTokens`, and the C# and Go SDKs call it `MaxTokens`.

**`next(...)`.** The text block is located by `type`. Its index isn't fixed, because `claude-opus-5-6` might skip thinking on a simple question and return the `text` block alone. The value is trimmed and compared with the allowed letters.

**The exception.** It reports `stop_reason` so that the caller can choose a recovery:

- `max_tokens` means that a `text` block might be missing, so call again with a higher limit.
- `refusal` means that Claude declined, and another model can be tried.
- Any other value calls for resending the request or reporting the failure.